The platform engineer at a craft brewery chain has a nightly shell script, a Grafana alert and a few imports in a reporting service, all built around the keg-inventory agents the company hosts itself. She plans to jump from release 0.15.0 to 0.20.0 and wants to know whether any of that glue needs editing.

It does. Self-hosted Claude Managed Agents changed a name in the releases after 0.15.0: `cma-onprem` became `cma-server`. Anyone who upgrades from 0.15.0 or earlier has to update three kinds of things wherever they name a command or an SDK helper package: scripts, imports and alerts. She searches her repositories and monitoring rules for the string `cma-onprem` and replaces each reference to a command or helper package with `cma-server`. On Kubernetes, the server's Deployment can still be named `cma-onprem`; the `earlierNames` setting in the server values file covers that case separately.